**Worked example: onboarding a developer to the Claude API**

Priya has joined a team that builds on Claude Platform, and she has never used the Claude API. Her lead, Tomás, assembles a reading list from Anthropic's learning resources and matches each link to a need. The order is his own choice.

He begins with instruction. Priya prefers to learn one step at a time, so the first link is https://academy.claude.com/courses, where Anthropic's Courses give step-by-step lessons on building with Claude.

Lessons bring new vocabulary, so Tomás adds the Glossary as a tab to keep open: https://platform.claude.com/docs/en/about-claude/glossary. It covers the key terms and concepts that come up when working with Claude and with language models.

After the lessons, Priya will want code that she can reproduce herself. For that he lists the Claude Cookbook, found at https://platform.claude.com/cookbook, whose content is replicable code samples and implementations.

The team's product will eventually ship, and Tomás wants her to read about production work before it does. His last link is the overview of the use case guides, https://platform.claude.com/docs/en/about-claude/use-case-guides/overview. These guides go in depth on building common use cases with Claude for production.

When Priya asks whether the list is complete, Tomás tells her that it covers four of the five learning resources. The one he left out is the Quickstarts, which are deployable applications built with the API, and he is saving it for the day she wants something to deploy.